Can a deployment with a suspended schedule still be fired by hand in Claude Managed Agents (beta)? Yes. Consider a developer who paused a cron-scheduled deployment to investigate a problem and now wants one test run without restarting the timetable. Calling `POST /v1/deployments/{deployment_id}/run`, the RunDeployment operation, triggers that run even though the deployment is paused. This works because the pause operation, PauseDeployment, suppresses only the triggers that come from the schedule.